**Q: I'm building a dashboard of new workspaces from Claude's Compliance API. Do creation events give me only an ID, or can I get the name and other details too?**

You can get more than the ID. `GET /v1/compliance/activities` returns a `platform_workspace_created` activity when a workspace was created. It carries `workspace_id`, the tagged ID of the new workspace, plus several optional fields, including these:

- `name` is the name of the workspace.
- `display_color` is its display color as a hex code, such as "#ACA1CC".
- `external_key_id` is the tagged ID of the customer-managed encryption key that the workspace uses.

When the workspace has no customer-managed encryption key, `external_key_id` is absent. All three fields are typed as an optional string or null, so give your dashboard a fallback for missing values.